Claude for commerce's Claude Code plugin turns the blueprint's design into a commerce agent built against your own systems. To do so, it reads your clone of the blueprint repository (https://github.com/anthropics/commerce-agents) and uses that as its reference. The plugin ships with the blueprint, which is Anthropic's open-source reference implementation of a shopping agent for customers and a merchant agent for store operators. For installation steps, consult the README in the repository.